**Suppose a cold-call session shows that my problem is the whole topic and not one case. Does the Law Student plugin hand off to anything else?**

It does. The `cold-call-prep` skill in the Law Student plugin of Anthropic's claude-for-legal repository tells Claude that when prep surfaces a weak spot in the subject, not just the one case, it should follow with the plugin's Socratic drilling skill:

```
/law-student:socratic-drill [subject]
```

A second handoff concerns memorization. If the rule from the case is one the student should memorize, Claude is instructed to offer to add it to the flashcard deck. The two triggers are separate: the subject drill depends on a weakness broader than the case, while the flashcard offer depends on the rule being worth memorizing.